**Q: Requesting Safety Cases with a valid `sk-ant-admin01-...` key, getting 403. It isn't expired or disabled. Ideas?**

Look at when the key was created. That prefix marks a Console Admin API key, and one created before the Safety Cases API was available to your organization gets a 403 error when it requests Safety Cases. Create a new Console Admin API key while that API is available, then resend the request with it.

The status fits what you observed: an expired or deactivated key would return a 401, while a 403 means that the key authenticated. This fix is for Safety Cases requests. If the failing call was a flagged message read, its 403 can have other causes and messages.